With a discovery deadline approaching, a litigation support manager asks whether the review tool can hand over the documents it clears and hold back the rest, which would save his team a step.

That step is outside what the privilege-log-review skill in the claude-for-legal litigation-legal plugin does. The skill says it does not produce or withhold documents, and it divides the roles this way: "It advises; attorney decides; attorney acts." What his team receives from `/privilege-log-review` is a reviewed log with each entry marked ✅ (privileged), ✅ + ⚠️ (designation kept and flagged) or ❌ (recommend removing the designation). The attorney must review all ⚠️ and ❌ entries before any action, and producing or withholding a document remains the attorney's act.